`user.custom_tool_result` is the event that answers a custom tool call in Claude Managed Agents, and it is keyed by `custom_tool_use_id`. Custom tools take results, not confirmations: sending `user.tool_confirmation` for a custom tool id returns a 400. In the assistant-ui × Claude Managed Agents quickstart, the custom tool is `show_chart`, and the controller answers it automatically as soon as it renders. If the tab closes mid-turn, the answer goes out the next time the session is opened.